**Q: Is there a way for a user to save everything from Claude Desktop into one file? We run it on our own cloud provider, and I set `exportEnabled` but nothing changed.**

The feature is session export in Claude Desktop on 3P (Claude Desktop on a third-party provider). `exportEnabled` sits under `claudeAiImport` and has no effect unless `enabled` is also `true`, so check that setting first. Session export also needs 4.23118.0 or later on both the exporting and importing device.

It saves a user's Claude Desktop data, such as sessions, projects, memory, scheduled tasks, skills, and uploaded plugins, to a zip file. The zip file is unencrypted, and it doesn't include Claude Code CLI sessions.